The Claude connector observability dashboard, which shows how connectors published in Claude's directory perform across Claude product surfaces, became available in public beta on June 8, 2026. Inside Claude it is found under Directory in Organization settings. Reaching it requires Admin or Owner access on a Team or Enterprise plan, although Enterprise Owners can also delegate access through a custom role.